**Q: Two quick hook questions for Claude Code: did Notification hooks ever get matchers, and can the SDK set its own hook timeout?**

Each got a yes in November 2025. Claude Code 2.0.37, released on November 11, 2025, added matcher values for Notification hook events. The timeout change followed in version 2.0.41 on November 14, 2025, which gave the SDK support for custom timeouts for hooks. The two changes apply to different areas: the matcher values concern the Notification event specifically, and the custom timeouts were listed as an SDK change. For both capabilities together, 2.0.41 is the first release that included them.